Ranking prompt cache misses by size calls for a rough count of the input that followed the point of change. Claude API cache diagnostics provides one for its four `*_changed` miss types, calculated from byte lengths ahead of tokenization. The estimate suits judging scale but should not be used for billing, and it may disagree with `usage.input_tokens` or sometimes exceed it. The integer sits beside `type` in `cache_miss_reason` under the name `cache_missed_input_tokens`.